Noor's coding assistant has been in a very long session, and her service asks Claude to condense the history before going on. The call returns HTTP 529. Her error handler, which treats every failure of this step as a malformed conversation, discards the session.

On the Claude Messages API (`POST /v1/messages`), this summarizing step is called compaction, and the response's `error.details.error_code` was `compaction_unavailable`. The compaction could not be completed for a transient server reason, and the right response is to retry the request.

Problems with the request itself use HTTP 400 codes, such as `compaction_incomplete_turn`, when the compaction request ends on an unfinished `assistant` turn, or `compaction_nothing_to_summarize`. Noor updates the handler so that `compaction_unavailable` sends the same request again and keeps the session.